`snapshot` is a system prompt field that version 0.2.153 of the Claude Agent SDK for Python added to `SystemPromptPreset`, in a release that also introduced the `SystemPromptCustom` typed dict. When `snapshot` is True, the session keeps the system prompt recorded on its first request, which improves prompt-caching behavior across resumed sessions. When it is False, the prompt is rebuilt on every request, which helps while iterating on `append` text. The feature requires CLI 2.1.257 or later.